The head of customer support at a software company keeps a shared document of standing instructions, and every new agent pastes it into Claude on day one. She would like people to open the app and find the workspace already prepared.

Claude Desktop on 3P offers `managedProjects` ("Managed projects"), a managed-configuration key holding an array of objects, available since version 20.10192.0. It defines ready-made projects, and each user gets their own copy. Claude gets a project's instructions in each task in that project.

The copies belong to the users, who can change, archive, or delete them. When the administrator edits a project later, the update reaches only copies that users haven't changed. Removing a project from the key doesn't take it back either, since users keep their copy.